**My build failed after a minor upgrade. Is that a bug?**

*I bumped only the middle number of the `Anthropic` package and a helper class I call no longer compiles. It's not documented anywhere, but it was accessible. Surely they violated their own versioning?*

Probably not. The Anthropic C# SDK's versioning policy explicitly allows backward-incompatible changes in minor versions for library internals that are technically public but not intended or documented for external use. An accessible yet undocumented helper fits that description, so it can change without a new major version.

The durable fix is to rewrite that code against documented parts of the SDK, such as `AnthropicClient`, `client.Messages.Create` and `MessageCreateParams`. If you keep calling the internal helper, expect that a later minor upgrade could break the same code again.